Reading, changing or removing one existing Zoom task requires its ID and a single shared path. Task details come from a GET request, the operation named `getTaskDetail`. Changing fields uses PATCH, named `updateTask`, and removing the task uses DELETE, named `deleteTask`. All three go to `/tasks/items/{taskId}` in the Zoom Tasks API, as listed under the Tasks tag in the partner-built Zoom plugin's reference for Claude.